**Pre-training and fine-tuning**

Pre-training and fine-tuning are the two stages in which large language models like Claude are trained. During pre-training, the model learns patterns from billions of examples. Fine-tuning has a different goal: it teaches the model to follow instructions helpfully. Knowing how the two stages divide the work is useful background for anyone deciding what such a model can and can't reliably do in a business.